Sessions attached to a Claude Code self-hosted runner can be allowed to continue past the first shutdown signal. On Claude Code v2.1.238 or later, the runner can respond to an initial `SIGTERM` or `SIGINT` by continuing to serve them for a set number of minutes, after which it releases whatever is still attached and exits. Increase the stop timeout on the host first. The behavior is disabled at the default of `0`; enable it with `SELF_HOSTED_RUNNER_DEFER_SHUTDOWN_MAX_MS` (milliseconds) or `--defer-shutdown-max-min <n>` (minutes). It is a feature of self-hosted environments, the Team and Enterprise public beta.

```bash
SELF_HOSTED_RUNNER_DEFER_SHUTDOWN_MAX_MS=600000
```